Reasoning and answer text draw on one shared allowance in a Claude API request, so a long stretch of thinking leaves less room for the reply. That shared allowance is also the tool for enforcing a strict limit on thinking spend, since total output cannot go past it. A response that runs into the limit stops there and carries `stop_reason: "max_tokens"`. The parameter that sets this allowance is `max_tokens`, and it should be chosen with both thinking and response text in mind.